# Review of a rollout plan for Claude Code and Cowork under a BAA

The plan under review comes from a Claude Enterprise organization that has applied the HIPAA configuration. This setting brings Claude Code (local mode) and Cowork (local mode), sessions on members' own computers, under the Business Associate Agreement (BAA). Each quoted line needs a correction.

> "Applying the configuration switched fast mode off for us."

Verify this, because applying the configuration does not change the fast mode setting. Fast mode in Claude Code is a research preview that an Owner turns on in **Organization settings > Claude Code**. The BAA does not cover it, so protected health information (PHI) cannot go through it.

> "Once an Owner enables the Gmail and GitHub connections, they are approved for PHI."

Enabling them changes availability only. Google Drive, Gmail, Google Calendar, custom connectors and the built-in GitHub integration are turned on in **Organization settings > Connectors** and remain uncovered. Desktop extensions, added one by one to the **Desktop extension allowlist** on that page, are uncovered too. So is Claude in Chrome, which is enabled in **Organization settings > Claude in Chrome**.

> "Security scanning will catch problems in the plugins we distribute."

Skill and plugin security scanning is unavailable while the configuration is applied. Add a step in which each skill and plugin is reviewed before members receive it.

> "Teams will use Claude Tag in Slack and Claude Design."

Remove Claude Tag, which is not available. Claude Design (claude.ai/design) stays off until an Owner turns it on in Organization settings and is not covered. Claude Science, in beta, has the same status as Claude Design.